A freelance developer named Tunde maintains a tutoring app built on Claude for a language school. He has switched on one of the platform's capabilities after reading about it, but he can't tell whether his setup is a good one. He learns best by watching someone do a thing well, and written explanations haven't settled the question.

The capability he is unsure about is prompt caching, and the Code with Claude session "Getting more out of the Claude Platform" covers it by demonstration. According to the session's description, "Through live demos you'll see what great prompt caching looks like." That format suits Tunde, because the description promises a look at strong use of the capability, which he can compare with his own app.

To see the demos, he can find the session's page on claude.com and select "Watch recording."